**Keeping sandbox state alive between turns of an agentic search**

A long research question on the Messages API can span several API calls, and what Claude builds in the code execution tool's sandbox during one call should still be there in the next. To carry that state forward, the client reads the container ID from each response and sends it back as the `container` request parameter. With the Anthropic Python SDK, where `request` is the dictionary passed to `client.beta.messages.stream(**request)` on each turn, two lines do it, and they leave `request` unchanged when a response has no container:

```python
if getattr(response, "container", None) is not None:
    request["container"] = response.container.id
```